Phase 4, Risk Profile Evaluation, of the Risk Assessment and Assumption Analysis skill in Anthropic's Bio-Research plugin has Claude look for four red flags, using a 1-5 risk scale on which 4 is unlikely and 5 very unlikely. The Late High-Risk Problem is a level 4-5 assumption that won't read out until more than 18 months in. The Multiple Miracles means more than 2-3 assumptions at level 4-5. The Dependency Chain is high-risk assumptions stacked in sequence. The Ostrich Pattern is starting with low-risk work while avoiding the high-risk tests.